**Which Claude models give the deepest discount on prompt cache reads?**

Measured as a share of each model's base input price, there are three rates:

- **2.5%:** Claude Fable 5.2, Claude Mythos 5.2, Claude Fable 5.1, and Claude Mythos 5.1.
- **5%:** Claude Opus 5.6, Claude Opus 5.5, Claude Sonnet 5.6, and Claude Sonnet 5.5.
- **10%:** models such as Claude Sonnet 5.

No single percentage holds across the lineup, and the dollar cost also depends on the base price. Claude Fable 5.2 at 2.5% of $8 and Claude Sonnet 5 at 10% of $2 both come to $0.20 per million tokens, while Claude Sonnet 5.6 at 5% of $2 comes to $0.10.